**Keeping Claude in one channel, or out of one channel**

Suppose Claude should stay active in one Slack channel but be off across the rest of its workspace. In Claude Tag admin settings, leave that channel's own enable switch on and turn off **Enable Claude Tag in this workspace**. For the reverse goal, removing Claude from just one channel, turn off **Enable Claude Tag in this channel** on the channel's page. Enterprise organizations have these switches, as do some Team organizations.